**Welcome memo for engineers joining a Claude Managed Agents project**

You will spend most of your time on the session event stream, so here is what it is and where it runs.

Claude Managed Agents communicates through events. Our application does three things with a session. It opens the event stream to follow the work in real time. It sends events to direct the agent, including interrupting or redirecting it mid-run. It supplies an answer whenever the session pauses for input. Build the habit of opening the stream before sending anything: a stream shows only what is emitted after it opens, and the reverse order sets up a race condition.

Keep in mind that this is a beta feature, identified by the beta header `managed-agents-2026-04-01`. You can use it, in beta, on the Claude API, on Amazon Bedrock, on Claude Platform on AWS, and on Claude Models on Google Cloud (Anthropic managed).

When you pick a model for a new agent, choose from the supported IDs:

| Name | Supported model IDs |
| --- | --- |
| Opus | `claude-opus-4-5-20251101`, `claude-opus-4-6`, `claude-opus-4-7`, `claude-opus-4-8`, `claude-opus-5`, `claude-opus-5-5`, `claude-opus-5-6` |
| Sonnet | `claude-sonnet-4-6`, `claude-sonnet-5`, `claude-sonnet-5-5`, `claude-sonnet-5-6` |
| Haiku | `claude-haiku-4-5-20251001`, `claude-haiku-5-5` |
| Fable | `claude-fable-5`, `claude-fable-5-1`, `claude-fable-5-2` |
| Mythos | `claude-mythos-preview`, `claude-mythos-5`, `claude-mythos-5-1`, `claude-mythos-5-2` |

The table holds twenty IDs. Copy them exactly: `claude-opus-4-5-20251101` and `claude-haiku-4-5-20251001` include a date, and the other eighteen do not.